**Just checking before I wire this up: for Zoom Contact Center chat on Android, I log in first and only then bring up the interface, correct?**

Correct. The Contact Center Android SDK lifecycle guide in the partner-built Zoom plugin, from Anthropic's knowledge-work-plugins repository, launches a Chat channel by calling `login()` and then `fetchUI()`, in that order. A ZVA channel follows the same two-call sequence, since the guide groups Chat and ZVA together:

```
login()
fetchUI()
```

Launch comes after channel initialization, so the service should already have been obtained from `ZoomCCInterface`, initialized with `service.init(item)` and given its listeners. Video differs, because login is typically internal for that flow.